Birthdays, required minimum distribution (RMD) age, Medicare eligibility at 65 and Social Security decision points are the key dates that go toward an advisor's client review prep doc. They come in with the list of household members, any freeform notes or comments, the open tasks and action items, and a service history of recent requests, complaints and referrals the client has given. All of it is drawn from a system such as Salesforce, Redtail or Wealthbox in the CRM step of `/pre-meeting`, a skill in Anthropic's Claude for Financial Advisors plugin.